A team building a recipe app wants its GitHub Actions pipeline to call Claude to tidy ingredient lists, and they are unsure what the job must be told so it can log in with a short-lived token. Workload Identity Federation (WIF) fits: the workflow exchanges GitHub's signed identity token for a short-lived Anthropic access token. The job carries five environment variables:

```yaml
env:
  ANTHROPIC_FEDERATION_RULE_ID: fdrl_...
  ANTHROPIC_ORGANIZATION_ID: 00000000-0000-0000-0000-000000000000
  ANTHROPIC_SERVICE_ACCOUNT_ID: svac_...
  ANTHROPIC_WORKSPACE_ID: wrkspc_...
  ANTHROPIC_IDENTITY_TOKEN_FILE: /tmp/gha-jwt
```

The rule ID starts with `fdrl_` and identifies the federation rule, which determines which workflow runs can authenticate. The organization ID is a UUID, the service account ID starts with `svac_`, and the last variable names the file that holds GitHub's token. `ANTHROPIC_WORKSPACE_ID`, which starts with `wrkspc_`, is required when the federation rule covers multiple workspaces.